# Structured outputs for data extraction on Claude Platform

An invoice, as it arrives, is prose and numbers laid out for a human reader. Application code needs something different: named fields that it can look up. Structured outputs, a feature of Claude Platform, close that gap. The developer sends a JSON schema along with the request, and Claude's response follows that schema.

This makes the feature a natural fit for data extraction. Given the text of an invoice, a request can return the invoice number, the date, the customer name, the line items and the total as separate fields that a program reads directly.

An extraction request divides its work between two parts. The user message carries the unstructured text, preceded by a brief instruction such as "Extract invoice data from: ...". The schema carries the list of fields. A developer who wants another field in the result adds it to the schema, because the schema is what defines the shape of the response.

The feature has stable status on each of these platforms:

- Claude API
- Amazon Bedrock
- Amazon Bedrock (bedrock-runtime)
- Claude Platform on AWS
- Claude Models on Google Cloud (Anthropic managed)
- Claude Models on Google Cloud (Google managed)
- Microsoft Foundry

Support also depends on the model. Within the Opus family, seven model IDs work with structured outputs: `claude-opus-5-6`, `claude-opus-5-5`, `claude-opus-5`, `claude-opus-4-8`, `claude-opus-4-7`, `claude-opus-4-6` and `claude-opus-4-5-20251101`. Several Sonnet, Haiku, Fable and Mythos models support it as well.